**Miro connector: building boards from scratch**

The Miro connector lets Claude create new Miro boards without an existing one to start from. Claude generates layouts that the claude.com marketplace listing describes as "ready-to-run", for retros (retrospectives), sprint planning and product strategy. The elements named for these layouts are frames, sticky notes, cards, tables, docs and images. The use case is titled "Build new boards from scratch".